**I just started using claude.ai. Is there somewhere inside it to manage cookie and data-sharing choices, or do I have to go to Anthropic's main site?**

You can do it from claude.ai itself. Open the overflow menu in claude.ai and click "Settings > Help > Your privacy choices". From there you control how and when your personal data is shared or used. The main website, anthropic.com, has its own footer link, "Terms and policies > Privacy choices", and enabling global privacy controls in your browser is a third option. Keep in mind that Necessary cookies, the ones behind basic functionality like authentication and security, cannot be refused.